Four platforms let a developer have one Claude agent coordinate several others in a session, all in beta: Amazon Bedrock, Claude Models on Google Cloud (Anthropic managed), Claude Platform on AWS, and the Claude API. On Amazon Bedrock the choice is narrower, with no advisor models and only the `coordinator` type in the agent's `multiagent` block. This capability is multiagent orchestration, which belongs to Claude Managed Agents and falls under its beta header, `managed-agents-2026-04-01`.